A beekeeping-supplies shop has an agent rewrite hundreds of old product descriptions, and the developer refreshes a spending page every half hour, ready to pull the plug at $25. Claude Managed Agents can enforce that ceiling itself. When creating the session over raw HTTP, the developer adds a `budget` object to the body. The `amount` is an integer string in cents, so `"2500"` is a hard $25.00 cap. The cap is list-priced, USD is the only currency, and the budget must be set in this creation request. The agent has to exist already.

```bash
curl -X POST https://api.anthropic.com/v1/sessions \
  -H "Content-Type: application/json" \
  -H "x-api-key: $ANTHROPIC_API_KEY" \
  -H "anthropic-version: 2026-10-21" \
  -H "anthropic-beta: managed-agents-2026-04-01" \
  -d '{
    "agent": { "type": "agent", "id": "agent_abc123" },
    "environment_id": "env_abc123",
    "async_tools": { "type": "enabled" },
    "budget": {
      "type": "limit",
      "max_list_cost": { "amount": "2500", "currency": "USD" }
    }
  }'
```